Three talking points, recent company news, open HubSpot opportunities, the latest email threads, and bios of the attendees can arrive in a seller's Slack each morning as meeting preparation. The external meetings are found by reading the seller's calendar. A scheduled Claude task does this work, in the use case that Anthropic's Claude for sales page titles "Get a daily brief every morning."